**Fewer tokens per task can outweigh a move to a higher tier**

Higher score and lower cost can arrive together when a Claude app changes models. The mechanism is token use: a more capable model tends to need fewer tokens for identical work, a tendency that has been measured as a direction rather than a set amount. Teams that settle on a model at default effort before touching the effort setting never evaluate this option. The winning pairing they overlook, often the cheapest one available, is the stronger model at lower effort.